`type`, `path` and `reason` are the keys of an `input_transformations` entry, and each entry stands for a single thinking block. The array is how the Claude Messages API, under the beta header `thinking-binding-controls-2026-08-01`, reports replayed blocks that were dropped or failed a check.

```json
{"type": "thinking_dropped", "path": "messages.7.content.0", "reason": "prefix_binding_mismatch"}
```

Here `type` says that the block was removed, `reason` says that the history before it changed, and `path` locates it. Resolve the path against the `messages` array exactly as your client sent it.